**Q: Which app delegate events does my iOS app need to pass along to the Zoom Contact Center SDK, and what are the matching methods called?**

Four callbacks get forwarded, a step that the Zoom plugin's contact-center iOS reference in Anthropic's knowledge-work-plugins repository calls lifecycle bridging. The app delegate callback is on the left and the SDK method is on the right:

```
applicationDidBecomeActive    -> appDidBecomeActive
applicationWillResignActive   -> appWillResignActive
applicationDidEnterBackground -> appDidEnterBackgroud
applicationWillTerminate      -> appWillTerminate
```

Look closely at the third pair. The plugin's reference spells the SDK method `appDidEnterBackgroud`, with no "n" before the final "d", while the app delegate callback keeps the usual spelling, `applicationDidEnterBackground`.